**The Knock plugin for Claude: what it contains**

The Claude plugin marketplace on claude.com lists a plugin called Knock, described there as "Skills and MCP tools for building notifications with Knock". That description points to the two kinds of component in the plugin.

The first is an MCP connection. It carries the same name as the plugin, Knock, and it connects to `mcp.knock.app`.

The second is a set of skills, each with its own name and a short description of the job it covers. There are seven:

1. `knock-cli`
2. `knock-in-app-ui`
3. `knock-lifecycle-opportunities`
4. `knock-migrate-to-knock`
5. `knock-notification-best-practices`
6. `knock-product-messaging-strategy`
7. `knock-setup`

Two of these show how the plugin relates to a developer's working tools. The `knock-setup` skill covers three tasks. It connects Knock to the user's coding agent, it discovers and builds notification workflows, and it recommends how the user's application should trigger those workflows. For the triggering task, what it produces is a recommendation.

The `knock-cli` skill addresses a different tool, the Knock CLI (command-line interface). It supplies guidelines for using that CLI to manage the notification resources in a Knock project, with workflows and templates named as examples of such resources.

Workflows therefore appear in both descriptions, from two angles. In `knock-setup` they are discovered, built and matched with advice on triggering, while in `knock-cli` they are among the project resources that a developer manages through the CLI.